A worker process that exits mid-conversation takes the SDK's copy of the messages with it, because that copy lives in memory only. Applications on message threads (beta, Claude Messages API) therefore keep their own record whenever a conversation has to outlive the process. While the process runs, the memory copy does useful work: it supplies the whole conversation for a single replay after any of three errors, `thread_already_continued`, `thread_continue_in_flight` and `thread_not_found`. The component behind this behavior is the SDK thread helper, created in Python and TypeScript with `client.beta.messages.thread(...)`.